Kamal Vasquez is an executive assistant comparing travel plugins for Claude, and he keeps a spreadsheet of each one's tools, the named actions a plugin makes available. Having noted Tineo's flight and friend tools, he wants to see what else it lists.

Tineo's page in the Claude marketplace also shows these:

```
assistant_airbnb_search_trip
assistant_airbnb_search_user
audit_travel_documents
batch_segment_create
diagnose_failed_import
generate_packing_list
get_day_of_travel_brief
get_travel_stats
affiliate_program_catalog
discover
fetch
```

Some line up with capabilities Tineo describes in words: with Tineo connected, Claude can search Airbnb stays, generate packing lists, and find details across trips and travel documents. For his notes column, Kamal should record two conditions. A Tineo account is required, and changes update the Tineo itinerary without booking, cancelling or changing reservations with travel providers or charging the user's card.